**Caching instructions that stay the same on every Claude request**

A system prompt rarely changes between requests, which makes it one of the most common things to cache when calling Claude. To have Claude store its work on those instructions, express `system` as a list with a text block and mark the block. A Python version, with shortened prompt text:

```python
system = [{"type": "text",
           "text": "You are a senior software...",
           "cache_control": {"type": "ephemeral"}}]
```

The marker `"cache_control": {"type": "ephemeral"}` is a cache breakpoint, the mechanism by which Claude's prompt caching is told where the cached portion ends.